**Q: Where did the "Projects" tab for Code sessions go in Claude Desktop? And is search inside a session still limited to what's on screen?**

The tab was renamed. In Claude Desktop v1.13576.0, released 2026-06-16, the Code sessions tab changed from "Projects" to "All sessions". It began listing your non-project sessions alongside project sessions, and it gained an Environment filter that accepts multiple selections.

The search limit that you remember was lifted in the same release. Find-in-page was improved to search the entire session transcript instead of only the text scrolled into view. The find bar was also fixed to take keyboard focus reliably when opened.